Prompt cache diagnostics in the Claude Messages API compare the current request with an earlier one, which `diagnostics.previous_message_id` identifies. Sometimes the API holds no stored record of that earlier request. The response then sets the `type` of `diagnostics.cache_miss_reason` to `previous_message_not_found`. A developer who sees this value should not conclude that the `model`, `system`, `tools` or `messages` were altered, because the reason concerns the missing record and doesn't mean that this request changed.